**What file format does an mcp-builder evaluation use?**

XML. Under the MCP Server Evaluation Guide in Anthropic's mcp-builder skill, the output is an XML file whose root element is `<evaluation>`. Inside it go `<qa_pair>` elements, one per question, and each pair holds a single `<question>` and a single `<answer>`. Two of the guide's sample pairs look like this:

```xml
<evaluation>
   <qa_pair>
      <question>Find the project created in Q2 2024 with the highest number of completed tasks. What is the project name?</question>
      <answer>Website Redesign</answer>
   </qa_pair>
   <qa_pair>
      <question>Find the repository with the most stars that was created before 2023. What is the repository name?</question>
      <answer>data-pipeline</answer>
   </qa_pair>
</evaluation>
```